**Q: OK, so my MCP client called `resources/list` and got back `"nextCursor": "eyJwYWdlIjogM30="`. What do I actually do with that string to get the rest?**

Send another list request and put that value in `params.cursor`. The field is named `nextCursor` in the Model Context Protocol (MCP) response and `cursor` in the request:

```json
{
  "jsonrpc": "2.0",
  "id": "124",
  "method": "resources/list",
  "params": {
    "cursor": "eyJwYWdlIjogM30="
  }
}
```

Pass the string along unchanged, since cursors are opaque tokens that clients must not parse or modify. This example leaves out the `_meta` request metadata for brevity. Under MCP specification version 2026-07-28, every real request MUST include the required `_meta` fields, so add them before you send it.